**One of three conditions makes a demand default to material**

A single trigger is enough to make "create a matter" the default for a demand letter. The first trigger is the type of demand: `cease-desist`, `breach-cure`, `employment-separation` or `preservation`. The second is money, meaning a desired outcome whose dollar value meets or exceeds the medium-severity band recorded in the plugin's `CLAUDE.md`. The third is the counterparty, when the dispute landscape identifies it as a customer, competitor or frequent adversary. A demand that meets none of the three defaults to no matter. This is the heuristic used by `/demand-draft` in the litigation-legal plugin of Anthropic's claude-for-legal repository.